**Claude Science: Life sciences** is one of two plugin sets that can be added to Claude during Claude Science setup. It holds plugins for genetics, proteins, drug research, and other life sciences fields. The set also connects Claude to research databases, including PubMed, bioRxiv, ChEMBL, and Clinical Trials. It does not work alone: using it requires the other set, **Claude Science: Research and analysis**.